Planning his move from the standalone Claude Science app, a neuroscience professor blocks out a whole afternoon to save every file by hand and upload it to Claude. He can skip that. Moving work to Claude needs no download: he chooses the projects to add at claude.ai/move-claude-science.

Downloading makes sense only if he can't add his work there, or if he wants his own copies, for example of older file versions, which don't come over. Organizations with HIPAA compliance enabled should also download or copy their skills and Specialists, since those don't come over for them.

The download steps require access to the standalone app, which runs out after December 16, 2026 (January 8, 2027 for Enterprise). After that, files can still be copied and chats read without the app.